**Q: I'm the infra person, but I'm not an admin in our Claude Enterprise org. Can I set up an MCP tunnel by myself?**

Not entirely. Setting up an MCP tunnel in Claude Enterprise with Docker Compose divides the work between two roles. As the engineer, you deploy the tunnel stack (the containers that run on your side, including a proxy and a tunnel client) on a Linux host, and you run the setup commands in bash or zsh. Everything that happens in claude.ai, such as creating the tunnel and its tokens, belongs to an Owner or Primary Owner of the organization, so arrange time with one. The Docker Compose route is for a Linux host or VM. If your target is Kubernetes, set the tunnel up with Helm instead.